**Deprecated fields: `max_thinking_tokens` and `debug_stderr` (Python Agent SDK)**

`max_thinking_tokens` and `debug_stderr` are the two deprecated fields of `ClaudeAgentOptions` in the Python Agent SDK. Code that sets `max_thinking_tokens` should use `thinking` instead, which takes a `ThinkingConfig`. Apart from the deprecated `debug_stderr`, the dataclass has a field named `stderr`, which accepts a callback that takes a string and returns nothing.

```python
debug_stderr: Any = sys.stderr  # Deprecated
stderr: Callable[[str], None] | None = None
max_thinking_tokens: int | None = None  # Deprecated: use thinking instead
thinking: ThinkingConfig | None = None
```